**Q: Which Claude Code tool manages routines? A teammate on Amazon Bedrock can't find it.**

Routines are now called cloud scheduled tasks, and the tool is `RemoteTrigger`. It creates, updates, runs, and lists cloud scheduled tasks on claude.ai, and it backs the `/schedule` command. Your teammate can't find it because `RemoteTrigger` is not available on Amazon Bedrock, nor on Claude Platform on AWS, Google Cloud's Agent Platform, or Microsoft Foundry. It requires a Pro, Max, Ultra, Team, or Enterprise plan, and organization policies can remove the tool. On Claude Code v2.1.317 or later, creating, changing, or running a task needs permission.